In a Zoom Video SDK integration, the identifier to read from the Zoom Realtime Media Streams (RTMS) webhook payload is `session_id`, where code written for webinars would read `meeting_uuid`. The zoom-rtms skill, found in the partner-built Zoom plugin of anthropics/knowledge-work-plugins, stresses this difference. It gives the Video SDK webhook event as:

```
session.rtms_started
```